**I keep seeing "beta header" mentioned around the Claude API and honestly don't know what it's for. Do I send it once to switch something on?**

A beta header is a value sent with a request that gives you access to experimental features and new model capabilities before they become part of the standard API. For Claude Managed Agents, which is in beta, sending it once isn't enough: every request to a Managed Agents endpoint needs it. The SDK and the `ant` CLI attach it for you. Raw HTTP requests send `anthropic-beta: managed-agents-2026-04-01`, unless the documentation page of the feature being called gives different header instructions.